After several one-off upgrade projects, an engineering director at a retailer asks what a more disciplined operation would look like day to day. The example maturity model in Anthropic's code modernization playbook answers with its third level of four, called Systematic, which follows Ad hoc and Planned. Three things mark it. Dedicated teams follow standardized processes with clear metrics. Living inventories track technical debt scores and modernization readiness, going beyond the basic lists of lines of code, age and criticality found at the Planned level. AI tools continuously analyze the legacy code, documenting business rules and suggesting refactoring. The director can test her organization against each: whether a dedicated team exists, whether the inventory scores debt and readiness, and whether AI analysis runs continuously.